**Which file was an Office agents session working on?**

An administrator reviewing an Office agents session often needs to know which file the work concerned. For a direct provider deployment, meaning one that authenticates against Amazon Bedrock, Google Vertex AI, or a gateway, the answer is recorded in the traces delivered to the organization's custom OpenTelemetry collector. Once `session.id` has narrowed the spans to one continuous add-in session, the attribute that names the file is `document.url`.